The cutover checklist for a travel agency's itinerary builder covers code, credentials and billing. The agency is moving the product from the Claude API to Claude Models on Google Cloud (Anthropic managed), the Anthropic-operated Claude API reached through a Google Cloud project. One line reads "account arrangements: unchanged," on the assumption that whatever Anthropic granted the company follows the company.

That line is wrong, because setup creates a new Anthropic organization, separate from the existing one. Two kinds of arrangement need their own checklist entries. A Zero Data Retention arrangement on the existing organization doesn't carry over to the new organization. A beta that is limited to selected organizations needs the same access on the new organization, since being selected on the old one doesn't cover it. The developer checks both against the new organization before switching itinerary traffic over.